**We built our own MCP tunnel images to work with the company forward proxy. How do we get Docker Compose to run them?**

Edit the `.env` file in your Claude Enterprise tunnel's deployment directory, since the Compose file reads its images from there. `PROXY_IMAGE` takes your build of `tunnel-gateway`, and `TUNNEL_CLIENT_IMAGE` takes your build of `tunnel-client`. Write each as a repository plus a digest:

```bash
PROXY_IMAGE=<repository>@<digest>
TUNNEL_CLIENT_IMAGE=<repository>@<digest>
```

Make the change for each image that you built. Then sign in to your registry on every host that runs the stack. If you built no images for the forward proxy, this step doesn't apply.